Small tool schemas leave tool search with nothing to save, short loops give context editing and compaction little to act on, and a task without numeric work has no use for code execution. All three situations arose in the cookbook's worked example of Claude API cost optimization, where even the levers nearest to paying off on cost lost a correct answer apiece. Developers should expect the majority of levers to miss on their own workload too. A cost profile of the workload, built before any change, shows which levers apply.